Estimating the cost of a long Claude answer gets harder when that answer arrives in pieces. A report might stop at `max_tokens`, be resumed, stop again at the server timeout and be resumed once more, which makes one turn out of multiple requests. A cost estimate for that report has to follow the billing rules for all the requests in the turn. Those rules are the Resumable Messages pricing rules, part of the Claude API beta that uses the header `resumption-2026-10-08` and lets a paused turn be resumed.